Given only the ID of a Files API document, Java code can still hand that document to Claude as input in a user message. The document block references the file by its ID, is wrapped with `ContentBlockParam.ofDocument(...)` and is sent next to a text instruction. The Claude Java SDK method that takes the ID is `.fileSource(...)` on `DocumentBlockParam.builder()`.

```java
.addUserMessageOfContentBlockParams(List.of(
    ContentBlockParam.ofDocument(
        DocumentBlockParam.builder().fileSource(id).build()),
    ContentBlockParam.ofText(
        TextBlockParam.builder().text("Summarize this").build())))
```